`ZOOM_ROLE` is a required environment variable in the Android Meeting SDK reference of the Zoom plugin, a partner-built Claude plugin in Anthropic's knowledge-work-plugins repository. It sets the signature role and takes one of two values:

| Value | Role |
| --- | --- |
| `0` | attendee |
| `1` | host |

The reference gives the app's business logic as the place this value comes from, so the app itself decides which role applies.